# Troubleshooting: a Claude Code skill does not apply when expected

**Symptom 1.** A team wrote a skill telling Claude to lint files, expecting linting on each save, but the skill does not come into play during ordinary editing requests.

**Cause.** A skill is a set of instructions that activates based on what the user is asking, which makes skills request-driven. A file save is an event rather than a request. The Claude Code feature that responds to events is the hook: hooks are event-driven and fire on things like file saves and tool calls.

**Fix.** Use a hook that runs the linter every time Claude saves a file. Choose a hook over a skill in these cases:

- An operation should run on every file save.
- Input needs validation before specific tool calls.
- An action by Claude should have an automated side effect.

Skills remain the better choice than hooks for knowledge that informs how Claude handles requests and for guidelines that affect Claude's reasoning. A guideline on how to weigh a design decision, for example, is skill material and not hook material.

**Symptom 2.** An instruction to use TypeScript strict mode was written as a skill, and it is missing from some conversations.

**Cause.** The skill activates only for requests that match it, so other conversations go without the instruction.

**Fix.** Put the strict mode instruction in the CLAUDE.md file. Claude Code loads that file into every conversation, so a rule meant for the entire project is always in context.